**The `server_tool_use` object inside `usage`**

`server_tool_use` is an object within the `usage` section of a Claude API response, next to `input_tokens` and `output_tokens`. For the code execution tool, which runs commands in Anthropic's sandboxed container, it contains `code_execution_requests`, the field that tracks code execution usage for that response. In this example the value is 1:

```json
{
  "usage": {
    "input_tokens": 105,
    "output_tokens": 239,
    "server_tool_use": {
      "code_execution_requests": 1
    }
  }
}
```